"File not found" is all a property manager's invoice-sorting agent reports after its move to hosted infrastructure, although the PDFs sit on the developer's laptop exactly where they were yesterday.

The agent no longer looks at that laptop. Under the Claude Agent SDK, built-in tools ran in the developer's process against the local filesystem, with `cwd` and `add_dirs` (`additionalDirectories` in TypeScript) naming folders. Claude Managed Agents (beta) offers the same tools, but they run in the session sandbox and work on `/workspace`. In Python they are enabled like this:

```python
agent = client.beta.agents.create(
    name="invoice-sorter",
    model="claude-opus-5-6",
    tools=[{"type": "agent_toolset_20260401"}],
)
```

The invoices have to reach the sandbox as session resources, which take the place of local paths. The developer uploads them through the Files API and mounts them as `resources` (`Resources` in C# and Go). Anyone deploying on Amazon Bedrock should first read Claude Managed Agents for Amazon Bedrock.